**How do I recover after deploying with a different organization ID?**

I tweaked the command from **Connect storage**, and **Test setup** now can't assume the verify role.

**Answer:** For Enterprise Frontier Safeguards (EFS, in beta) customer-owned storage, the command must run exactly as shown so that the external ID and role names are right. Run the dialog's command again. If Terraform then stops because the organization ID changed, its message says what to add. CloudFormation has an exception: if your stack's name differs from the one in the dialog's command, treat it like a changed `RoleDigest`. Open the stack whose deploy succeeded, and check **Created time** and the `BucketName` output. If the stack predates your first deploy for this bucket yet shows this bucket, run nothing more and contact your Anthropic account team at once.